**Semantic-based chunking**

Semantic-based chunking is the most sophisticated way to split documents for a RAG (Retrieval Augmented Generation) pipeline built with the Claude API. It divides the text into sentences, uses natural language processing to determine how related consecutive sentences are, and builds chunks from groups of related sentences. The method produces the most relevant chunks. It is also computationally expensive and more complex to implement than the other chunking strategies.